The `echo` route's URL, `https://echo.<your-tunnel-domain>/mcp`, reaches the sample MCP server through a Docker Compose deployment of MCP tunnels on Claude Platform (research preview). It suits end-to-end verification, which consists of calling one of the tunnel's upstream MCP servers, the servers configured under `routes` in the proxy config, from Anthropic's side. An upstream server can be attached to a Managed Agent or to the Messages API. For a tunnel domain of the form `abcd1234.tunnel.anthropic.com`, the address reads `https://echo.abcd1234.tunnel.anthropic.com/mcp`.